# Environment credentials and hand-set headers in C#, Go and TypeScript

An Anthropic client can pick up a credential that never appears in your source code. In the SDKs for Claude API version `2026-10-21`, a key in `ANTHROPIC_API_KEY` goes out as `Authorization: Bearer <key>`, exactly like a key passed through `ApiKey` (C#), `option.WithAPIKey` (Go) or `apiKey` (TypeScript). In C# and TypeScript this is the header that `AuthToken` and `authToken` already use.

A developer who adds `X-Api-Key` for a proxy therefore has a second job, which is keeping a credential out of `Authorization`.

**C# (`Anthropic` 13.0.0)** clears both options, so nothing from `ANTHROPIC_API_KEY` or `ANTHROPIC_AUTH_TOKEN` accompanies the header:

```csharp
AnthropicClient client = new(
    new ClientOptions
    {
        ApiKey = null,
        AuthToken = null,
        ExtraHeaders = new Dictionary<string, string> { ["X-Api-Key"] = apiKey },
    }
);
```

**Go** deletes the header, which blocks a key found in `ANTHROPIC_API_KEY`:

```go
client := anthropic.NewClient(
	option.WithHeader("X-Api-Key", apiKey),
	option.WithHeaderDel("Authorization"),
)
```

**TypeScript (`@anthropic-ai/sdk` v1)** sets the default header to `null`, so the key is not sent in `Authorization` as well:

```typescript
const client = new Anthropic({
  apiKey,
  defaultHeaders: { "X-Api-Key": apiKey, Authorization: null }
});
```

One group of components ignores these settings. The environment work poller and worker receive a key of their own. In TypeScript they omit the `X-Api-Key` and `Authorization` default headers from their requests. In Go, `environments.WorkPoller` and `environments.EnvironmentWorker` omit a hand-set `X-Api-Key` from theirs.